**Seeing where output tokens went in the beta Messages API**

Billing in the Claude Platform's beta Messages API uses `output_tokens`, the inclusive and authoritative total. A developer may also want to know how that total divides by category, for instance how many of the billed tokens went to internal reasoning that may have been summarized before it was returned. A separate read-only breakdown exists for this kind of observability. It is found in `BetaMessageDeltaUsage` under `output_tokens_details`, which is nullable and typed `BetaOutputTokensDetails`.

```
BetaMessageDeltaUsage object
  output_tokens_details: BetaOutputTokensDetails or null
```